**Q: I'm new to all this and a bit lost in the product names. My employer gave me Claude for Work. Does Anthropic's explanation of deleting Team and Enterprise data cover me?**

Yes. The Anthropic Privacy Center article on deleting data sent via Team and Enterprise plans is written for Anthropic's commercial products, and Claude for Work is one of its named examples, along with the Anthropic API. In short, it says that on Team and Enterprise plans your conversations are maintained so you can see your history, that deleting a chat removes it from that visible history, and that Anthropic also retains data in backend systems. For the specifics of deleting data sent via the API, it refers readers to a separate article. Consumer products such as Claude Pro have different guidance.